To learn whether a model thinks between tool calls in Managed Agents, check two things. First, the platform must be Claude Models on Google Cloud (Anthropic managed), Claude Platform on AWS or the Claude API; both Amazon Bedrock and Amazon Bedrock (bedrock-runtime) show only the Messages API. Second, the model must have available status, not beta, in that platform's Messages API list. Claude Sonnet 4.6 on Claude Platform on AWS passes both checks, so it has interleaved thinking in Managed Agents.